**Q: Passing `'transporter'` in `requestOptions:` gives my `create()` calls a timeout, yet the identical array seems to do nothing on `createStream()`. Bug in the Claude PHP SDK?**

It's expected. For a per-request timeout on `createStream()`, the Claude API PHP SDK ignores `'transporter'` and reads `'streamingTransporter'` instead. Put this in the call's `requestOptions:`:

```php
use GuzzleHttp\Client as GuzzleClient;

$requestOptions = [
    'streamingTransporter' => new GuzzleClient(['timeout' => 5.0, 'stream' => true]),
];
```

The timeout also means something narrower here: it limits only the wait for the response to start, not the length of the stream. Keep `'stream' => true`, or nothing arrives until the whole response has and the timeout covers the entire stream. A stall mid-stream needs Guzzle's `'read_timeout'` as well.